A logistics firm's gateway throttles calls to Claude Opus 5.5 for a route-planning tool. The workspace has custom caps on requests and input tokens, but the gateway finds no number for output tokens and has been using a hardcoded guess.

The Rate Limits API, part of the Admin API, supplies the missing number when the workspace list endpoint `/v1/organizations/workspaces/{workspace_id}/rate_limits` is called with `include_inherited=true`. Each entry's `limits[]` then lists every limiter type the organization has a value for on that group, plus any type the workspace overrides. A limiter type is the quantity being capped, such as `requests_per_minute`.

No type is repeated. The workspace's override appears where one is stored, and the organization's value appears otherwise. One entry can therefore mix both: `requests_per_minute` at a workspace-set 1000, `input_tokens_per_minute` at a workspace-set 500000, and `output_tokens_per_minute` at the organization's 800000.